Mechanics at an auto shop often keep typing while their assistant works. Claude is reading a manufacturer's service bulletin online and checking the parts shelf through the shop's function when a mechanic adds, "it's the diesel model." The developer's instinct is to tuck that sentence in beside the parts results.

The Claude API does not allow that here. In a turn that combines a server tool, which Anthropic runs, with a client tool, which the shop's code runs, the follow-up user message must hold `tool_result` blocks and nothing else. Any block placed after them, text included, signals that the assistant turn has ended, and a directly called fetch that is still pending then causes a 400 error. The app should queue the mechanic's remark, send the results alone, wait for the turn to complete, and then send the remark as its own user message.